**A 400 error with `feature_unsupported_on_platform` when defining an outcome**

A request to a Managed Agents session on Amazon Bedrock (beta) that tries to define an outcome is rejected with status 400. If details accompany the error, the code found at `error.details.error_code` reads `feature_unsupported_on_platform`; details are not always present. The cause is that outcomes are unsupported on Amazon Bedrock, and the event that triggers the rejection is `user.define_outcome`.